**How to look into disapproved products with Windsor.ai for Shopping Feeds**

A merchant whose products have been disapproved or demoted in Google Merchant Center can investigate from Claude with Windsor.ai for Shopping Feeds. This Claude marketplace plugin works through Windsor.ai and is built for finding and fixing product feed and Shopping ads problems.

1. Run the feed command.

```
/feed-issues
```

The command returns the Google Merchant Center products that are disapproved, demoted or pending. Products are grouped by issue, and each group shows the number of products affected and the fix for that issue.

2. Check where the problem applies. The plugin's listing says that it shows why a product is disapproved or demoted, and that it gives product status by country and destination.

3. Ask about Shopping results. Questions about the Merchant Center product feed, or about clicks, impressions and CTR (click-through rate) by product, are what the google-merchant-center skill is used for.

4. See what the products earn. The listing also says that the plugin reports spend, revenue and ROAS (return on ad spend) per product in Google Shopping and Performance Max, Microsoft Shopping and Meta catalog ads, with free listing clicks alongside.

5. Make the change. The google-merchant-center skill does more than read data: it both analyzes and updates Google Merchant Center products through Windsor.ai.